**A teammate tried some prompts in Claude Console last week and lost them. Could I dig the text out through the Compliance API?**

No. Anthropic's Compliance API leaves out prompt text and model responses from Claude Console. It equally leaves out the prompts and responses of Claude API workloads that authenticate with an API key, so an application calling the Claude API that way is not covered either.

One exception exists: a flagged message that the Safety Cases API returns. Apart from that case, the Compliance API's content endpoints (chats, files, projects, project attachments, and session transcripts) serve Claude Enterprise data only.